The Claude logo's fill color is `#D97757` in Anthropic's samples for the sign-in button and the Linked billing button. The value is set through the `fill` attribute on the one `<path>` inside the logo's SVG, shown here with its path data shortened:

```html
<path fill="#D97757" d="..."/>
```

Both buttons are part of Claude Platform OAuth, a Beta Service that can change and might not be suitable for production use.